When the claude.ai OAuth access token supplied to Claude Code through the environment expires, the fix involves a restart. Claude Code keeps using the token that was set for the whole session, with running `/login` as the one exception. The user runs `claude setup-token` to obtain a fresh token, puts it in `CLAUDE_CODE_OAUTH_TOKEN`, and launches Claude Code again. Project and local settings are the wrong place for the new value, because the variable has no effect there.